**`--permission-prompt-tool` and changed inputs**

`--permission-prompt-tool` became stricter in Claude Code 2.1.359, released January 5, 2027. It was changed to refuse an allow response in which `updated_input` differs from the tool's input. A response that needs to alter the input must carry the new value under the key `updatedInput`, written in camel case with no underscore.